The Mapbox connector supplies Claude with location facts from live Mapbox data, according to its Claude marketplace listing. The listing names four kinds: addresses, places, coordinates and distances. It says that these come from the live data instead of the model's memory, and it presents this under the heading "Location answers you can trust."